**MCP events: should the subscription limit be checked before or after the setup hook runs?**

Before. The non-normative server SDK guidance in SEP-3415, the MCP Events Extension created 2026-10-05, says servers SHOULD enforce the subscription limit, reported as `ResourceExhausted`, before they invoke `on_subscribe`. That hook is the lifecycle callback in which a server sets up the upstream listener for a new subscription, such as joining a Slack channel for a `slack.message` subscription. If the hook ran first, the server would already have joined the channel for a subscription that it then refused. Checking the limit first means that a rejected subscription never provisions upstream resources.